**Routing each test case to the right syntax check**

When an evaluation dataset mixes JSON, Python and regex tasks, each output has to be parsed by the matching validator. The choice depends on `test_case["format"]`, and regex is the fallback: any value other than `"json"` or `"python"` is checked with `validate_regex`. The Claude Academy course "Claude with Google Cloud's Vertex AI" implements this routing in Python as `grade_syntax`:

```python
def grade_syntax(output, test_case):
    if test_case["format"] == "json":
        return validate_json(output)
    if test_case["format"] == "python":
        return validate_python(output)
    return validate_regex(output)
```